**Who has to press "start" on a weekly compliance scan agent?**

*We built the agent in Claude Managed Agents, but someone forgets to launch it about one Friday in three. I assumed sessions always need a person or a script to create them.*

Nobody has to, if you use a scheduled deployment. It runs an agent on a recurring cron schedule, and every firing creates a new session for that agent autonomously. A weekly compliance scan is exactly the kind of job it suits, along with other work that has a predictable cadence, such as nightly triage or an hourly monitor. Scheduled deployments are in beta and require the `managed-agents-2026-04-01` header, which the SDK sets automatically on `client.beta.deployments.*` calls.